**Q: How do I read what actually changed in a personal-settings event, and what data types should I expect?**

A: In the Claude Compliance API feed (`GET /v1/compliance/activities`), a `claude_user_settings_updated` activity lists its changes in a required `updates` array. Each entry has a `type` naming the setting, plus `previous_value` and `current_value`, which are optional and nullable. The value type depends on the setting: strings for `full_name` and `display_name`, and booleans for toggles such as `artifacts_enabled`, `latex_enabled`, `analysis_tool_enabled` and `chat_suggestions_enabled`. One entry might look like this:

```json
{
  "type": "artifacts_enabled",
  "previous_value": false,
  "current_value": true
}
```

Only certain settings are recorded now. `full_name`, `display_name`, `latex_enabled` and `chat_suggestions_enabled` are not among them, though older events may list them.